An apprentice electrician has read the same dense paragraph in his textbook four times and still cannot follow it. He has been learning to use AI for other tasks and wonders whether the skill carries over.

Anthropic says it does. One of the design principles behind Claude Academy, set out in a post on August 20, 2026, is that once you learn to use AI, it can supercharge your learning on any topic. Anthropic wrote that using AI effectively helps individuals and organizations upskill on virtually any topic, not only on AI itself. Its suggestion for a dense explanation is to ask Claude to draw a diagram explaining it. The apprentice could also prompt Claude for a Socratic discussion, which works through an idea by questions, or for an interactive explainer. Anthropic added that the products and models of that time merely scratched the surface of what is possible.